**Does a plugin keep following its marketplace default after I set an org-wide value?**

*I thought the marketplace default always applied underneath. We manage plugins with the Claude Enterprise Plugins API.*

No. A marketplace has a default installation setting (the value that governs who can use its plugins), and a plugin created through the API starts out inheriting it. Once you set the plugin's own organization-wide value, that inheritance stops.

The change is reversible. Remove the organization-wide setting later and the plugin returns to the marketplace default. Removal uses `DELETE /v1/organizations/plugins/{plugin_id}/installation_settings/{target}`. To see the current state, read `organization_installation_preference_inherited` on an organization-owned plugin, which tells you whether the organization-wide value comes from the marketplace's default.